**A Windows security policy is blocking Claude's workspace** is a message Claude Desktop shows on Windows devices connected to Claude for Government. It points to a Group Policy or MDM (mobile device management) policy applied to the device. Either the policy assigns the **Log on as a service** right without the `NT VIRTUAL MACHINE\Virtual Machines` group, or it lists that group under **Deny log on as a service**.